A developer who has already shown Claude two pictures and wants to compare them with new ones need not duplicate the old pictures in the latest message. All images from previous turns of the conversation stay accessible to Claude. The newest `user` turn of the Claude API request only has to hold the additional `image` blocks and the follow-up question about them.